Where a workspace's data is stored and whether human review applies are settings that the Admin API guards as a sensitive action, sent by default with an access token that has the `org:admin` scope. With the exception for API keys on, a tool limited to API keys can use an organization-scoped personal key or service account key, though never a Console Admin API key. The field that carries these settings in `POST /v1/organizations/workspaces` or `POST /v1/organizations/workspaces/{workspace_id}` is `inference_data_privacy`.